`auto_raise` is an object nested in `spend_summary` in the example response of the Claude API's beta Get Spend Limit Increase Request endpoint. It has three fields: `expires_at`, a timestamp; `reverts_to`, an object; and `spend_limit_increase_request_id`.

```json
"auto_raise": {
  "expires_at": "2019-12-27T18:11:19.117Z",
  "reverts_to": {
    "amount": "50000",
    "type": "amount"
  },
  "spend_limit_increase_request_id": "spend_limit_increase_request_id"
}
```

The `amount` inside `reverts_to` is a string in this example.